To add a Claude Tag Bundle (a named set of access for Claude in Slack) from a shell, send JSON containing a name, pass the API key as a bearer token, and include the beta value:

```bash
curl https://api.anthropic.com/v1/organizations/claude_tag/bundles \
    -H 'Content-Type: application/json' \
    -H 'anthropic-version: 2026-10-21' \
    -H 'anthropic-beta: experimental-claude-tag-2026-10-21' \
    -H "Authorization: Bearer $ANTHROPIC_API_KEY" \
    -d '{"display_name": "display_name"}'
```

Running the command twice produces two Bundles, since names can repeat. This command is a minimal call to the beta Create Bundle endpoint of the Claude Tag API.